**Custom tool permission policies: prerequisites**

A permission policy on a custom tool in Claude Managed Agents (beta) depends on your application, because your application is what runs custom tools. Before you set one, make sure your code acts on each call's outcome, given in `evaluated_permission`. Without that check, it can run calls that were denied or that still await approval. Older tool runners and environment workers can run denied calls too, so update to the latest SDK version first.